**Q: I just want a participant's video to show up in my app window without decoding anything myself. What do I call in the Zoom Video SDK for Windows?**

Use that user's canvas. In the Windows Video SDK guide from the partner-built Zoom plugin (`anthropics/knowledge-work-plugins`), `GetVideoCanvas()` on an `IZoomVideoSDKUser` returns an `IZoomVideoSDKCanvas*`, which is the SDK rendering path: the SDK draws the video directly into your window.

```cpp
user->GetVideoCanvas()->subscribeWithView(hwnd, aspect, resolution);
```

Here `hwnd` is your window handle. The canvas has three more methods: `unSubscribeWithView(hwnd)` stops rendering to that window, `setAspectMode(aspect)` sets the aspect mode, and `setResolution(resolution)` sets the resolution. It works for the local user and for remote participants.